**`ln -s` for shared skills in a meta-plugin**

Run from inside a marketplace plugin's directory, this command links to a skill named `foo` that a sibling plugin defines:

```bash
ln -s ../../shared-plugin/skills/foo ./skills/foo
```

Because the target resolves elsewhere in the same marketplace, Claude Code copies the skill's content into its cache in place of the link. A meta-plugin can fill its `skills/` directory this way. On Windows, use `mklink /D` from an elevated Command Prompt, or enable Developer Mode. Local-path installs and `command` sources in the default `copy` mode skip such a link.